Finding out which thinking blocks the Claude API dropped isn't possible from a token counting response, because it carries no such list. A Messages response does report them, with the beta `thinking-binding-controls-2026-08-01` and a model that supports thinking, in entries like this JSON:

```json
{
  "type": "thinking_dropped",
  "path": "messages.1.content.0",
  "reason": "prefix_binding_mismatch"
}
```

These entries live in an array named `input_transformations`, and that array is what token counting on the Claude API never returns.